A meal-kit company already reaches its recipe MCP server from claude.ai through one Kubernetes cluster, and is adding a second install in another cluster. The engineer asks whether to reuse the first credential or have everything created again.

For another install of an existing Claude Enterprise MCP tunnel, the Owner opens that tunnel's page instead of creating a new tunnel, and makes a new connect token named for this install. Under **Connect tokens**, the Owner clicks **Create connect token**, enters a name, and selects a lifetime under **Expires in**.

The token is shown once, so the Owner copies it immediately and records when it expires. It needs careful handling, because any tunnel client that connects with it can receive any request for the tunnel. It goes to the engineer through the organization's secrets manager.